Roofing crews need to know whether it is raining at a job site right now, so a contractor's dispatch app gives Claude a function for it through the Claude API. The developer called it `weather`. A colleague reviewing the code asks whether it returns today's conditions, a forecast or last year's rainfall, and the label cannot answer that.

Tool names on the Claude API should be specific, which makes `get_current_weather` a better choice than `weather`. The longer name states the action and the kind of data returned. The change goes in the `name` field of the tool definition, next to the description and the JSON Schema for inputs:

```json
{
  "name": "get_current_weather",
  "description": "Get current weather for a location",
  "input_schema": {
    "type": "object",
    "properties": {
      "location": {
        "type": "string",
        "description": "City and state, e.g., San Francisco, CA"
      }
    },
    "required": ["location"]
  }
}
```